**The trust chain of a self-provisioned MCP tunnel**

A manually installed MCP tunnel on Claude Platform (research preview) relies on a chain with three links: a certificate authority (CA) that you create, a registration of that CA with Anthropic, and a server certificate that the CA signs. Anthropic uses the registered CA to verify the inner TLS handshake with your proxy.

*The root.* The CA is self-signed. `openssl req -x509 -newkey rsa:2048 -nodes` produces `data/ca.key` and `data/ca.crt`, with `-days 3650` and `-subj "/CN=mcp-tunnel-ca"`. Three extensions are attached on the command line:

```bash
  -addext "basicConstraints=critical,CA:TRUE" \
  -addext "keyUsage=critical,keyCertSign,cRLSign" \
  -addext "subjectKeyIdentifier=hash"
```

Stating them explicitly removes any dependence on the `openssl.cnf` defaults of the host's distribution, so the CA meets the certificate requirements wherever it is generated.

*The registration.* The file to register is the CA certificate, `data/ca.crt`. On the tunnel detail page in the Claude Console, the **Certificates** section offers **Add certificate**. The modal takes a `.pem`, `.crt` or `.cer` upload through **Choose file**, and it also takes pasted text, such as the output of `cat data/ca.crt`. A successful registration clears the **Needs certificate** badge shown next to the tunnel's name.

*The leaf.* The server certificate has to cover subdomains of the tunnel domain, so its Subject Alternative Name (SAN) must include `*.<tunnel-domain>`. The reference extension file `data/tls.ext` names both the bare domain and the wildcard, identifies the issuing CA, and marks the certificate for server authentication:

```text
subjectAltName = DNS:${TUNNEL_DOMAIN},DNS:*.${TUNNEL_DOMAIN}
authorityKeyIdentifier = keyid,issuer
extendedKeyUsage = serverAuth
```

With programmatic access, the setup component generates the CA and server certificate and registers the CA instead.